`sensitivityLabels` goes on the built-in Microsoft 365 entry of `managedMcpServers` in third-party (3P) Claude Desktop deployments. It blocks OneDrive files, SharePoint files and Outlook email that carry the Microsoft Purview labels listed in it. Claude Desktop v5.11492.0 (2026-11-12) added it to the configuration reference. Update devices first, because versions before 5.1231.0 block only files, or nothing at all.